# Worked example: one month against a Claude Tag spend limit

An organization that bills in US dollars sets its Claude Tag spend limit, the monthly cap on what Claude in Slack can draw from the organization's usage balance, at $2,000.

**Usage passes $1,500 (75%).** Claude is working in a thread in `#support` at that moment. It posts a heads-up at the top level of `#support`, where the whole channel can see it, including people who weren't in the thread. The message opens with `:warning: Heads up`, states the share of the limit used, and says that an Owner of the Claude organization can raise the limit.

**Usage passes $1,800 (90%).** This time Claude is working in `#design`, so the second heads-up goes to `#design`. The 75% notice isn't repeated, because each threshold posts at most once per month for the organization's limit.

**Usage reaches $2,000.** Claude stops partway through a request and tells the requester in the thread that it couldn't finish. The requester asks an admin to raise the limit.

**The limit is raised to $3,000** at `claude.ai/admin-settings/usage/claude-tag`. Heads-ups can now post again on the way to the new amount, at $2,250 and $2,700.

Two details would change the picture. If `#support` had its own per-channel limit, it would also get 75% and 90% heads-ups for that limit, each at most once per month. Usage in a one-to-one DM with Claude doesn't post a heads-up.